How long does a customer's request sit in line before the agent gets to it? The owner of a 3D-printing shop wants to know, and her developer has been guessing from the moment the first reply appears.

Claude Managed Agents puts a better signal on the session's event stream. Every event there has a `processed_at` field, an ISO 8601 timestamp that is set when the event finishes processing. For events that the client sends, such as `user.message` and `user.interrupt`, the field holds `null` for as long as the event is queued behind earlier ones. The agent's processing of the event fills it in.

The shop can note its own send time and compare it with the `processed_at` value. `user.define_outcome`, `user.custom_tool_result` and `user.tool_result` never wait in the queue and arrive with the timestamp already set.